**Q: I pulled a role's permissions from the Claude API's compliance endpoint, and I'm not convinced I got all of them. How can I tell, and how do I fetch the rest?**

Check `has_more` in the response. For List Compliance Role Permissions (`GET /v1/compliance/organizations/{org_uuid}/roles/{role_id}/permissions`), that boolean says whether more records exist beyond the current result set. The `next_page` field, a string or null, holds the token for retrieving the following page.

These two fields of a response show that more records remain:

```json
{
  "has_more": true,
  "next_page": "cGFnZV90b2tlbl9leGFtcGxlXzE3MzQ1Njc4OTA="
}
```

Send that token as the `page` query parameter of your next request, and repeat until `has_more` is false. Treat the token as an opaque string, since its format may change without notice.